A wedding-planning agent on Claude Opus 5.5 finishes comparing venues, then hands its full history to a second beta tool runner that has budgeting tools. The first request of the new phase comes back as a 400.

The cause lies in the earlier reasoning. The new runner starts a new message thread (beta; the Messages API briefly stores the conversation) by sending the whole conversation in a create request. Different `system` or `tools` values make the existing `thinking` and `redacted_thinking` blocks invalid, and that request can fail. This holds on Claude Fable 5.2, Claude Mythos 5.2, Claude Fable 5.1, Claude Mythos 5.1, Claude Opus 5.6, Claude Opus 5.5, Claude Sonnet 5.6, Claude Sonnet 5.5 and Claude Haiku 5.5, and it applies equally to a new thread from the SDK thread helper.

Removing every such block from the carried-over history avoids the error. Claude Opus 5.5 then answers without that earlier reasoning.